A QA tester files a bug that reads only "Zoom permissions broken." The developer sends it back, asking for more, and the tester wants to know what to include.

The Zoom plugin's Token and Scope Troubleshooting guide, part of a partner-built Claude plugin in Anthropic's knowledge-work-plugins repository, explains that token scope errors are endpoint-specific. Knowing that something failed is not enough without knowing which call failed. The guide says to capture three things:

1. The HTTP method and path, for example:

```
GET /v2/users/me/token?type=zak
```

2. The full error response body from Zoom.
3. The token's `scope` string, if it is present in the token response.

With those three items in the ticket, the developer can compare the scopes the token holds against the scopes that specific endpoint requires.